**Our base image bakes in `AWS_DEFAULT_REGION=us-east-1`, and the deployment manifest adds `AWS_REGION=us-west-2`. Go service on Claude Platform on AWS. Which region wins?**

`us-west-2` wins, assuming your code doesn't set `AWSRegion` when it calls `anthropicaws.NewClient()`. The beta Claude Platform on AWS client treats `AWS_DEFAULT_REGION` purely as a fallback. It looks first at the region option passed at creation (`AWSRegion` in Go, `aws_region` in Python), next at `AWS_REGION`, and only then at `AWS_DEFAULT_REGION`. Remove `AWS_REGION` from the manifest and the baked-in `us-east-1` would take over.

Every SDK follows that order except Java, which reads the environment only when you call `AwsBackend.fromEnv()`. Workspaces are bound to a single AWS region, so check that the winning value matches your workspace.